A brand designer, Elodie, exported an ornate vector illustration to use as a background in the Claude Code Desktop app. A simple test drawing appears, but the real one doesn't.

Her background is a mod's backdrop `Svg`. In the Desktop app, it isn't drawn if its `source` goes past any of these limits:

- 128 levels of nested tags, counting the root `<svg>`.
- 512 filter elements whose names start with `fe`, such as `<feOffset>` or `<feMergeNode>`.
- 256 `<pattern>`, `<mask>`, `<clipPath>`, and `<marker>` elements combined.

Quoting matters for the first limit. Every attribute value should be quoted, as in `width="40"`, or tags that aren't nested can count as levels. Elodie should flatten nested groups, reduce her filters and masks, and confirm that no attribute value in the export lacks quotes.